An aquarium maintenance company has an agent that pulls a tank's water readings and then chooses which equipment record to open next. Its developer sees the calls but wants to read the reasoning that connects them.

That reasoning is interleaved thinking, the thinking that happens between tool calls. On the Messages API it is part of adaptive thinking. To read it, set `display` to `"summarized"` and check the thinking blocks in every response of the loop. With Claude Opus 5.6, the response to a request that returns a tool result can open with thinking about that result. In the Python SDK, where `tools` and `messages` hold the tool definitions and the history:

```python
response = client.messages.create(
    model="claude-opus-5-6",
    max_tokens=16000,
    thinking={"type": "adaptive", "display": "summarized"},
    tools=tools,
    messages=messages,
)

for block in response.content:
    match block.type:
        case "thinking" if block.thinking:
            print(f"Thinking: {block.thinking}")
```